**Q: How does Claude for Manufacturing catch stray geometry in a Fusion document?**

Its CAD adapter reference requires a document integrity check around every design or CAM step, because the add-in can replay an earlier script and land geometry from a previous call. Every body and sketch is listed read-only before the step and again after it. Each new one must be something the step created, by name; anything else is foreign geometry, and the step fails. The result goes in the geometry estimate's `document_integrity` with both lists. A clean result is recorded too, and "Not checked" is reported as a result. Foreign geometry in a fresh document means the add-in is replaying, so the user is told to restart Fusion, and there is no retry until they have.